Some Claude Code plugins execute JavaScript within Claude Code itself, and an administrator reviewing what runs on the organization's machines may want to restrict that group. An organization is able to do so, either by limiting these plugins or by switching them off. In Claude Code, the plugins that run JavaScript this way are called mods.